`claude-3-7-sonnet-20250219`, `claude-sonnet-4-20250514` and `claude-sonnet-4-5-20250929` are Claude Sonnet models that were retired on Anthropic-operated platforms in 2026, so requests to them fail there. The first was deprecated on October 28, 2025 and retired on February 19, 2026. The second was deprecated on April 14, 2026 and retired on June 15, 2026. The third was deprecated on September 30, 2026 and retired on November 30, 2026, although Claude Sonnet 4.5 is available as a deprecated model on partner-operated Amazon Bedrock (`bedrock-runtime`).